In its validation snapshot, the Zoom plugin's Meeting SDK iOS Guide (in anthropics/knowledge-work-plugins) lists the Zoom material that it covers. On the documentation side, coverage includes setup and get-started pages, the default UI and custom UI feature tracks, PKCE/start/join/auth, and FAQ and error-code pages. Separately, the guide's API reference snapshot includes class/protocol maps, file references and member lists.